**Google Cloud, Anthropic managed: where do the project and workspace go when reading Claude file metadata?**

Both go in the URL. On Google Cloud (Anthropic managed), the Get File Metadata path `/v1/files/{file_id}` sits after a prefix containing your project ID, the `global` location, your workspace ID and `invoke`. The bearer token is an access token printed by gcloud:

```bash
curl https://claude.googleapis.com/v1/projects/$ANTHROPIC_GOOGLE_CLOUD_PROJECT/locations/global/workspaces/$ANTHROPIC_GOOGLE_CLOUD_WORKSPACE_ID/invoke/v1/files/$FILE_ID \
    -H 'anthropic-version: 2026-10-21' \
    -H "Authorization: Bearer $(gcloud auth application-default print-access-token)"
```

The host is `claude.googleapis.com`. The shell runs `gcloud auth application-default print-access-token` and inserts its output into the `Authorization` header. Since the workspace ID is already part of the path, this example request sends no `anthropic-workspace-id` header.